Doubling an image's width and height from 1920x1080 px to 3840x2160 px adds no tokens on Claude Haiku 4.5: either version ends up at 1456x819 px and 1,560 visual tokens, each a 28×28-pixel patch. On Claude Opus 5.6 the same change raises the count from 2,691 tokens, with no resizing, to 4,784 tokens after a reduction to 2576x1449 px. The first pattern belongs to the standard tier (models other than Claude 4.7 and later), and the second to the high-resolution tier (Claude 4.7 and later).